Most of the effort in modernizing a legacy COBOL system goes into exploration and analysis. That work includes mapping how thousands of lines of code depend on one another, writing down workflows that no one recalls, spotting risks that would take human analysts months to find, and gathering the insight a team needs before it makes decisions. According to Anthropic, these phases can be automated by its agentic coding tool, Claude Code.